**Is Claude's bash tool limited to Anthropic's own API, or can I use it on a cloud provider? And which models?**

You can use it on every model, through the Messages API, and it is not restricted to the Claude API. The bash tool, which lets Claude request shell commands that your application runs, is available on these platforms:

- Claude API
- Amazon Bedrock
- Amazon Bedrock (bedrock-runtime)
- Claude Platform on AWS
- Claude Models on Google Cloud (Anthropic managed)
- Claude Models on Google Cloud (Google managed)
- Microsoft Foundry

Its status is stable on each of them, and the current tool version is `bash_20250124`.